# Code review: a team's first Claude Approvals policy

A pull request adds this policy file for Claude Approvals, the GitHub check that reports who still has to approve a change. Approvals is in public beta for Team and Enterprise plans as part of Claude Ship. The description reads: "Observe only, so it's free and nothing changes."

```yaml
# .claude/approvals.yml
version: 1
mode: observe
rules:
  - purpose: "A change takes two people, and Claude doesn't approve."
    paths: ["**"]
    verdict: { claude: comments, seats: 2 }
```

**On `mode: observe`: keep it.** Starting in observe mode is the way to set up Approvals. The **Claude Approvals** check will display the decision that this policy would make, without enforcing it.

**On the rule: change requested.** We rely on Code Review, the Claude Ship agent that reviews our pull requests automatically, and merging this file can switch those reviews off. They normally stop when every changed file in a pull request is under a directory with a policy file and no rule for those files names the `claude/code_review` classifier. This rule doesn't name it. Please list it under `advisory`:

```yaml
rules:
  - purpose: "A change takes two people, and Claude doesn't approve."
    paths: ["**"]
    verdict: { claude: comments, seats: 2 }
    advisory: [claude/code_review]
```

With that line, automatic reviews continue for the files that the rule matches.

**On the description: please correct "free".** Observe mode carries no billing exemption: reviews and classifier runs are billed in it. The charge is by tokens and comes out of the organization's usage credits, covering the Code Reviews and classifier runs that a policy starts.

**On `seats: 2`: a note only.** This asks for two people, and the author can be one of them. `claude: comments` means that Claude doesn't approve.